Tasks that live inside webpages have their own tool on Claude Platform, separate from computer use. A developer deciding how to equip a Claude Opus 4.8 agent for in-page work can choose the browser use tool, which this model supports. The exact identifier is `browser_toolset_20260801`, not to be confused with `computer_toolset_20260801`, the toolset through which Claude Opus 4.8 supports computer use.